**Twenty-one APIs for managing Zoom groups**

Full group management in Zoom's classic OAuth scopes spans 21 APIs. Eight are the reads also found under `group:read:admin`, and thirteen make changes: three for groups (create, update, delete), three for members (add, update, delete), two for group admins (add, delete), three for updating group settings, locked settings and webinar registration settings, and two for Virtual Background files (upload, delete). The Zoom plugin's `classic-scopes.md` lists this whole set twice, under `group:write:admin` and, for sub accounts' groups, under `group:master`.